**We moved self-hosted Claude Managed Agents to an `anthropic-messages` gateway. How do I let the model keep its earlier thinking?**

There is a check first, then a setting. Confirm that your model gateway forwards both the whole `anthropic-beta` header and the `thinking.block_binding` request field. Once it does, set `inference.thinking_binding` to `true` in the server's settings file:

```yaml
inference:
  provider: gateway
  thinking_binding: true
  gateway:
    url: "https://llm-gateway.example.com/v1/messages"
    format: anthropic-messages
    model_map:
      claude-opus-5-6: "corp-claude-opus"
```

Follow that order. If the setting is on while the gateway drops the header or the field, turns can fail. Restart your servers after editing the settings file.